**Messy instruction files that still load**

Owen inherited a game studio's repository in which some instruction files have no header block, some were saved with Windows-style line endings, and one has a summary several paragraphs long. He wonders whether he must fix all of them before mounting the repository.

The repository skill scanner in Claude Managed Agents (beta `managed-agents-2026-04-01`, Anthropic-hosted `anthropic_cloud` environments only) is lenient about frontmatter, the YAML block of `name` and `description` that opens `.claude/skills/<name>/SKILL.md`. A file without frontmatter is still announced, using its directory name as the name and an empty description. CRLF line endings parse fine. A long description is flattened to one line and truncated past 2,000 characters.

Because the description is what a request gets matched against, Owen adds one wherever it is missing and trims the long one to say what the skill does and when to use it.